For a title to stand apart from 14-16pt body copy, it needs a size of 36pt or more. Body text, meaning paragraphs and lists, belongs on the left rather than in the center, since only titles may be centered, and titles carry no closing period. These three text conventions appear in the "Avoid (Common Mistakes)" list of the `pptx` skill that Anthropic publishes for Claude in the anthropics/skills repository.